**Decision guide: where to put new text during a Claude tool loop**

An agent on the Claude Messages API often has something to tell the model between tool rounds. The right location depends on who wrote the text, which model runs, and how long the text should apply.

**The end user typed it, and the model is Claude Sonnet 5.5 or Claude Haiku 5.5.** Avoid the system role. These two models have training against prompt injection through tool results, and they might dismiss a system message directly after a tool result as untrusted. Add a `text` block after the last `tool_result` in the same `user` message:

```json
{
  "role": "user",
  "content": [
    { "type": "tool_result", "tool_use_id": "toolu_01", "content": "12 passed, 0 failed" },
    { "type": "text", "text": "Also update the changelog before you finish." }
  ]
}
```

**The end user typed it, and another supported model is running.** A `role: "system"` message after the tool results can relay it.

**The application wrote it.** On Claude Sonnet 5.5 and Claude Haiku 5.5, reminders and other notices go in a system message following that `user` message. When a round has both a notice and user input, use both locations, and never merge them into one block.

**It should apply from now on.** Leave `clear_at` at its default of `"never"`, so the model receives the text at that position on each request containing it.

**It matters for one turn only.** Set `clear_at` to `"next_user_message"` with the beta header `mid-conversation-system-clear-at-2026-08-21`. This turn-scoped message reaches the model once and afterward sits in history at no token cost. Several can be stacked after the last user message, such as a reminder and "The shell exited with status 137.", and all are delivered in order.